**Q: When my report request is vague, I figured the report-builder skill has Claude quietly pick a sensible interpretation and move on. Correct?**

No. The report-builder skill in Anthropic's Small Business plugin says that ambiguity gets recorded in Notes, not silently resolved. Notes is a field of the report spec, the saved definition of a report. When the owner clarifies something, the skill tells Claude to write down what they said, because six months later that note is the only record of why the number is calculated the way it is. The skill's sample weekly spec has this entry:

```
Notes:        Labor measured against revenue, not total costs (confirmed).
              AR aging is company-wide, not split by location.
```

AR there means accounts receivable.